Jonas sells a chess-coaching service built on Claude Opus 4.5 and the Claude API. His usage forecast assumes that each analysis spends exactly the 4,000 reasoning tokens he allots. The logs disagree: easy positions use fewer, and a few hard ones use more. He suspects a bug.

This is how extended thinking works. With thinking type `"enabled"`, the value in `budget_tokens` isn't enforced when it is used up. Actual thinking can fall short of the budget or go over it, so the number is neither a guaranteed spend nor a cap.

The hard limit is `max_tokens`. If Jonas needs a number that a response can't exceed, he should set it there and base his worst-case forecast on `max_tokens`. The `budget_tokens` value of 4,000 can stay, provided that, without interleaving between tool calls, it is less than `max_tokens`.